Rotation and history scrubbing are what Claude is told to recommend, prominently, if a project's `SECRETS.local.md` turns out to be tracked by git or to have been committed in the past. Tracking is tested with `git ls-files --error-unmatch`, which should fail, and history with `git log --all --oneline -- <path>`, which should be empty. A separate test uses `git check-ignore` to confirm that `analysis/.gitignore` exists and covers both `SECRETS.local.md` and `*.local.patch`. Together these form the secrets hygiene check in the Code Modernization plugin's `modernize-status` command.